Daniela Vasquez is organising a family reunion trip and has one practical worry before suggesting any planning tool. Her brother uses an Android phone, her mother has an iPhone, she works on a Mac, her husband is on a Windows desktop, and her uncle refuses to install anything and will only open a browser.

Tineo covers all five cases. According to its listing in the Claude plugin marketplace, the Tineo app is available on iOS, Android, MacOS, Windows and the web. Tineo is a travel-planning service that keeps flights, stays, transport, activities, tickets and travel documents in a shared itinerary, so each relative can reach the plan from the device they already own. More information is on Tineo's website, https://tineo.ai. If Daniela also wants to connect it to Claude, she will need a Tineo account.